`delegate_email` and `delegate_user_id` identify who received a Claude Enterprise admin setup checklist step on the `admin_setup_checklist_step_delegated` activity, which the Claude Compliance API returns from `GET /v1/compliance/activities`. `delegate_email` holds the address the step was delegated to and is present only when the delegate is not yet an organization member. `delegate_user_id` holds the tagged ID of the member who received the step and is absent when the step went to an email address that has not joined. Both fields are optional strings that can be null.